Two needs arise when one engineer drives several streams of work: having more tasks in flight, and keeping each stream focused. Anthropic's AI-native SDLC playbook meets the first with additional full Claude Code instances, each on a separate task in its own git worktree and unaware of the others, sharing only the engineer who steers them. These are parallel sessions. For focus, it uses scoped helpers inside one session, given their own context window and tool limits for recurring jobs like checking that the app runs as expected. Those helpers are subagents.